**Signing in on a remote machine**

Tomasz, a graduate student, works on his lab's server over SSH. When he tries to sign in to Claude Code there, he approves the login in the browser on his laptop, but the server never hears back, because the browser's callback to localhost can't reach a program running on another machine.

Claude Code 2.1.126 (May 1, 2026) addressed this case. From that release, `claude auth login` accepted the OAuth code, the authorization code from the browser sign-in, pasted straight into the terminal when the callback couldn't reach localhost. The change named three environments: WSL2, SSH sessions and containers.

Tomasz checks his version, starts the login on the server, and pastes the code into his SSH terminal:

```bash
claude --version
claude auth login
```